**Q: When I write prompts I tend to put MUST in capitals everywhere so the model takes the rule seriously. Should I write my skill the same way?**

The skill-creator skill in Anthropic's `anthropics/claude-plugins-official` repository advises against it. Its writing-style guidance is to explain to the model why things are important "in lieu of heavy-handed musty MUSTs."

The same guidance asks the author to use theory of mind and to make the skill general, not narrowly fitted to specific examples. On process, it says to begin by writing a draft, then look at that draft with fresh eyes and improve it.